**Checking, controlling and querying a Zoom cloud recording on Windows**

To find out whether a cloud recording can begin, a Zoom Video SDK for Windows application calls `canStartRecording()`. Starting and ending use `startCloudRecording()` and `stopCloudRecording()`, while `pauseCloudRecording()` and `resumeCloudRecording()` suspend and continue it. Each of those five calls returns a `ZoomVideoSDKErrors` value, as in this line from the Zoom plugin's example (anthropics/knowledge-work-plugins):

```cpp
ZoomVideoSDKErrors err = m_recordingHelper->startCloudRecording();
```

Reading the present state works differently, since `getCloudRecordingStatus()` returns the current `RecordingStatus`. All six methods belong to `IZoomVideoSDKRecordingHelper`, the type that `m_recordingHelper` points to.